# Worked example: a tutoring chat that gets harder as it goes

A math tutoring app calls Claude Opus 5.6 through the Claude Messages API with `thinking` set to `{"type": "adaptive"}`. In this mode, called adaptive thinking, Claude judges per request whether reasoning is worthwhile and how long it should run. Sessions open with easy drills and end with a multistep proof.

**Step 1: record the reasoning per turn.** The amount of thinking is reported in the response's usage, under `output_tokens_details`:

```json
{
  "usage": {
    "output_tokens": 505,
    "output_tokens_details": {
      "thinking_tokens": 163
    }
  }
}
```

Here `thinking_tokens` is 163. One reading says little, so the team logs the value over a sample of real sessions.

**Step 2: look at the last turn.** The proof arrives when the conversation is longest, and per-request thinking tends to shrink as a conversation lengthens. A late, difficult turn is the case to steer from the prompt, so the app ends that one user message with `Please think hard before responding.`

**Step 3: choose the control for everything else.** If whole sessions turn out too shallow, the team changes effort, the setting that governs how often and how deeply Claude thinks. Effort levels are calibrated, whereas prompts react to their exact words. Should the added sentence from step 2 change nothing, a more direct phrasing is the next thing to try. The team also avoids telling Claude to think less on proofs, since that can reduce quality on work that needs reasoning.

**Step 4: revisit the output cap.** Raising effort to `high`, `xhigh` or `max` makes Claude more likely to consume the whole `max_tokens` allowance. The team gives that limit extra room whenever it moves to one of those levels.